`ant beta:sessions connect` (ant CLI 1.32.0 or later) covers multiagent Claude Managed Agents sessions differently in its two views. The terminal view follows the session's primary thread, which includes the messages exchanged between the agent that the session runs and the agents it delegates to. The browser viewer, opened by adding `--web`, follows every thread of the session.